**My first scheduled digest from Claude Tag just landed and it's way too long, plus it leads with the wrong stuff. Do I have to scrap it and write the whole request again?**

No. Reply in the thread of that first post and say what you want different, for example that it should be shorter and lead with blocked items. Your digest is a routine, which is recurring work that Claude runs on a schedule, and Claude reads feedback in that thread, learns from it, and applies it to every later run. Treat the first result of any Claude Tag routine as a draft. A little shaping early keeps the posts useful and worth reading, so they don't become one more message that the channel scrolls past.